**Why does the commercial-legal setup bother asking about AI training clauses?**

The cold-start-interview skill, which runs first-time setup for the commercial-legal plugin in Anthropic's claude-for-legal repository, treats AI/ML training rights as a clause a team can't leave blank. In the skill's words, it is "the fastest-moving clause in SaaS contracts right now and every vendor has a default." Its warning follows directly: "If you don't have a position, you'll get the vendor's default." The interview therefore raises the topic in Part 2, where it builds the playbook (the team's negotiating positions), and records the answers in the team's practice profile.